A veterinary clinic chain wants an assistant that reschedules appointments and looks up vaccination dates. At the planning meeting, the IT manager keeps asking which way of building with Claude is "best", and nobody can answer.

A more useful question is how much control the clinic wants to keep, and how much implementation work it would rather hand to Anthropic. Claude's three build paths differ on that trade-off. With the Messages API, the clinic keeps the most control, but its developers write the agent loop (the cycle that drives the model and its tools step by step) and run their own tools and infrastructure. The Claude Agent SDK supplies the loop and tool execution in a process the clinic operates. Claude Managed Agents offloads the most, since Anthropic hosts the loop, tool execution and runtime. The clinic should settle its balance of control and workload first, then pick the matching path.